**Q: We already use CT Corp. My read is that their calendar wins if it disagrees with the entity-compliance tracker. Correct?**

Correct. The entity-compliance skill in Anthropic's corporate-legal plugin says that if you use CT Corp, National Registered Agents, or another registered agent service, that agent's compliance calendar is authoritative for your specific entities. The skill describes the tracker's role in these words: "use this tracker to organize and surface their data, not to replace it." The deadlines in the skill's own reference table reflect publicly available requirements as of its build date and can change, so the CT Corp calendar remains the reference point for your entities, and the YAML tracker is where you organize and view that information.